**Q: Now that Cowork exists, is regular Chat basically obsolete? Should I move everything over?**

Keep using Chat. Claude Cowork does not replace it. Chat is still where you go to think through problems, draft and refine text, brainstorm, ask questions and use Claude as a sounding board. Cowork adds a separate capability, which is handing Claude a whole piece of work and getting it back completed. Both are modes of the Claude desktop app. If you want to talk through how to frame a proposal, open Chat; if you want Claude to gather the material and produce the file, that is a Cowork task.